**I used Anthropic's Sales plugin a while back and remember it having only about nine skills. Did version 2.0 really add many more?**

Your memory is right, and so is the impression that it grew. Version 2.0 of the Sales plugin, from the anthropics/knowledge-work-plugins repository on GitHub, took it from 9 skills to 36.

The new skills in 2.0 cover ten areas: deal reviews, close plans, stakeholder maps, renewals, customer health, lead routing, CRM updates, meeting booking, inbox sweeps and team pipeline views. Some of these concern a single deal, such as a close plan or a stakeholder map, while others look wider, such as a view of a whole team's pipeline.